**Judgment lines and legal lines in the Small Business plugin**

Skills in Anthropic's Small Business plugin carry thresholds such as "flag a difference over 0.50," "expenses over 25 with no receipt" and "vendors paid 600 or more." The plugin's currency and locale rule sorts these numbers into two kinds.

| | Judgment line | Legal line |
|---|---|---|
| Examples | `0.50`, `25`, `200` | The 1099-NEC 600 line |
| Nature | Rounding and attention cut-offs | US federal law |
| How it is written | As a number in whatever the business invoices in | With its law named |
| When it applies | In any stored currency, with no conversion needed | Only when the stored `Country` is US |

No generic "contractor threshold" exists under the rule, because the 600 figure belongs to one regime. Deadlines follow the same logic. "Due 15 September" is a US federal estimated-tax date and shows up only on the US path.

The flows currently built for US rules are these:

- `tax-season-organizer` and `/tax-prep`, for US federal estimates and 1099s
- the opportunity sources in `grant-rfp-writer`, which are US federal and state portals
- the onboarding paperwork list in `hiring-screener`, made up of US forms
- the offer letter in `job-post-builder`, which uses US employment terms and already carries a jurisdiction disclaimer

A judgment line takes the business's stored `Currency` for its unit, which matches how the plugin handles amounts generally: skills emit them in that stored currency. Money that a payment processor settles in a different currency is treated separately. A Stripe payout in EUR to a GBP business is displayed in its own currency, with the settlement currency named, and is never silently converted.